A file path plus a 2,000-character preview is what replaces very long text from a Claude Code hook. The full text is written to disk and is not placed directly in context. Version 2.1.89 (April 1, 2026) made this change, and it applies to hook output that exceeds 10,000 characters.